`next_page` is the JSON field that holds the pagination cursor in a Claude Tag API list response while more pages remain. Send its value, exactly as received, in the `page` parameter (`Page` in C# and Go) of the following request. Continue that loop until a response shows `"next_page": null`. Never parse a cursor, edit one, or build your own. The Claude Tag API is in beta and available to Claude Enterprise organizations only.